A life science researcher who is new to the bio-research plugin may want to learn which MCP servers for literature, drug discovery or visualization are connected. Someone about to begin a project may want an overview of the analysis skills on offer. Both needs, along with first-time orientation and setting up the environment, are covered by the plugin's `start` skill, found at `bio-research/skills/start/SKILL.md` in Anthropic's anthropics/knowledge-work-plugins repository on GitHub.